**Q: I'm new to Anthropic's Email Agent Demo. What kinds of requests is the action-creator skill supposed to handle?**

The action-creator skill is meant for four situations. One is when a user wants reusable actions for their own workflows, as in "I often need to send payment reminders to ACME Corp". Another is setting up one-click operations for their vendors or customers, with "Forward bugs to engineering team" as the example. A third is automating repetitive email tasks with the user's specific context, such as "Archive newsletters from TechCrunch/Morning Brew". The last is building personalized email management tools for the user's business processes. In every case the result is a template for an operation the user runs by clicking in chat.